A newly hired associate advisor is reviewing a family whose written investment policy statement (IPS) sets its allocation targets. The firm also has model portfolios available, and he isn't sure which of the two the family's drift, meaning its distance from target, will be measured against.

In Anthropic's Claude for Financial Advisors plugin, the portfolio-rebalance-review skill states that a model from the model-research platform is not automatically the drift target. When the household has its own IPS, models feed only the Step 3 model-portfolio mapping, so for this family a model doesn't displace the IPS. The case differs when Step 2 sourced the target from a model, either one assigned to the household or one the advisor selected. Step 3 then tells Claude to score the holdings against that same model and never a different one.